Pull request chores come back all day: review comments need answering, branches need rebasing, stale PRs need closing. Claude Code can repeat such work on an interval with `/loop`, which runs locally and lasts at most 3 days at a time. Anthropic's Claude Code team shepherds PRs every five minutes with `/loop 5m /babysit`, puts up PRs for Slack feedback every half hour with `/loop 30m /slack-feedback`, and closes out stale PRs hourly with `/loop 1h /pr-pruner`. In each case the interval comes first and the slash command second.